An edtech company's offboarding tool removes departing staff from its Claude Console organization automatically. Next week a person with the `admin` role leaves, and the tool's developer wonders whether code can handle someone with that much authority.

In a Claude Console organization, it can. The Admin API, which manages organization members programmatically, removes admins when the request uses the right credential. An exception exists: in a few organizations, the removal request returns a 400 error with any credential. There, switching credentials does not fix the failure.

The tool should check the outcome of the removal, because a failed request leaves the admin's access in place. On an error, the developer can confirm the credential, and have the tool flag the case for a person if the 400 persists. Claude Enterprise organizations differ: their admins cannot be removed through the API at all.